**Friday's halt, Monday's surprise**

At a farming cooperative, an agronomist halts a soil-report comparison on Friday afternoon, intending to pick it up after the weekend. The developer's app assumes that a halted job waits forever, so it stops tracking it.

The comparison is a workflow run in Claude Managed Agents (beta), meaning one execution of a program that the agent wrote to coordinate many agents. A `user.interrupt` ends no run, but it might pause one. The lifetime of a paused run keeps passing, so the run can end with `timeout_error` while it is still paused.

The app can detect this ending, because a run that finishes after the interrupt still sends `workflow_run.status_ended`. The developer should keep handling that event after an interrupt and read its `result`. To continue in time, the app sends a `user.message` asking the agent to continue its runs.